**Ending a math lesson on the hardest case**

A mid-difficulty problem is not allowed to close a math lesson; the final item has to present the structurally hardest of the cases enumerated for the standard. In grades K–2 this is a start-unknown or change-unknown problem. The chosen case gets named in the field `shared.exit_ticket.teacher`. These rules govern the exit ticket, the final phase of the Lesson Sequence in the math guidance of the `k12-lesson-plan-creation` skill, found in Anthropic's k12-teacher-skills repository.